The OpenTelemetry span of a call that the API runs has a defined parent in a Claude Managed Agents session with async tools: it is a child of the turn span in which the call runs. A turn span is the span that covers one period of the `running` status. Managed Agents is in beta, and its beta header is `managed-agents-2026-04-01`.